**The Bring Claude’s memory too checkbox**

**Bring Claude’s memory too** is a checkbox in the **Review** step of the claude.ai import wizard in Claude Desktop on third-party (3P). It appears in version 20.10192.0 or later, when the export contains memory, and it decides whether that memory comes over. The box starts out selected if the user signed in to claude.ai, and cleared if the user chose a file. Select it only for an export that you made yourself, because Claude uses the imported memory right away in chats, tasks, and scheduled tasks.